Cross-platform portability is the purpose Anthropic gave for releasing its skills format openly. An update dated December 18, 2025, attached to the company's article on skills and Model Context Protocol (MCP) servers, reads: "We've published Agent Skills as an open standard for cross-platform portability." Skills supply Claude with the context it needs to use connections to external systems effectively, and the name of the open standard is Agent Skills.